**"Access restricted by network policy": do I have a firewall problem?**

*My Managed Agents sandbox script calls the Messages API with a key from our other Claude organization and gets a 403. Should I look at the host allowlist?*

The allowlist can be correct and you still get this. In Claude Managed Agents (beta), a Messages API call from a cloud sandbox with `limited` networking that uses another organization's key returns a 403 error with this message:

```text
Access restricted by network policy. Contact IT Administrator.
```

It appears even when the key is valid and `api.anthropic.com` is an allowed host. Restricted Claude API calls in general return a 400, 403, or 404 error, so don't search your logs for 403 alone. Move the call out of the sandbox to fix it.